For a school science fair, Gabriel and his daughter are designing a marble ramp with Claude. Their habit so far has been to print each attempt, watch it misbehave, and use up more filament.

Claude 3D Builds, available in beta on Pro, Max, and Ultra plans, has a view for checking behavior before anything is made. It is called Try it, and new designs include it. In that view, the two of them can interact with the ramp in a scene with simulated physics and see how it might act.

The simulation gives an estimate only. A design that passes in Try it can still fail once it is built. For any object that could hurt someone if it fails, a qualified person should review the design.